After unboxing a new laptop and signing in to Claude, a paralegal sees the previous layout instead of the one she has used for weeks. She assumes she lost access to it.

This can happen with the new look, the beta layout for Claude on the web and Claude Desktop that is rolling out gradually on Free, Pro, Max, and Ultra plans. The old look may appear the first time Claude loads after sign-in, or on a new device. The fix has two steps: she reloads the page, then opens a new chat.

One other case is expected behavior. Shared artifact links open with the old look, so a link to an artifact that a colleague sends her will show the older layout.